The developer of a firmware crash analyzer runs a Claude model at high effort and wonders how much he could save by keeping the model and turning effort down. One measured cost search on a frontier-hard eval gives a sense of the shape. Its winner, the entry tier at medium effort, was 46% cheaper than the same model at its high setting when averaged over fresh runs. The cheapest single pass from the selection round had suggested 50%, so the fresh-run mean is the figure to trust. Those numbers came from the eval harness's token ledger, and pricing cached tokens as the Claude API bills them makes the reductions a few points smaller. That winner was also noisier than baseline. He should run both effort settings on his own eval and compare means.